**Owner or Primary Owner: the source of a host's connect token**

An Owner (either the Owner or the Primary Owner role) is the person to ask for a connect token when a Docker Compose host is added to a Claude Enterprise MCP tunnel. The token is named for the host that will use it. Working from that host's deployment directory, you store it in `data/connect-token` before starting the stack with `docker compose up -d`.